A data analyst who works in Python gets a combined RNA-and-protein dataset exported by a colleague who works in R. He wants to confirm the protein numbers are untouched counts and, if they are not, tell her exactly what to export instead.

totalVI, the scvi-tools model he plans to use, needs raw integer counts for CITE-seq protein data. The scvi-tools troubleshooting guide in Anthropic's bio-research plugin checks the matrix stored in `adata.obsm["protein_expression"]`. Raw counts should have a minimum of 0 and be integers:

```python
protein = adata.obsm["protein_expression"]
print(f"Min value: {protein.min()}")  # Should be 0 if raw counts
print(f"Contains integers: {np.allclose(protein, protein.astype(int))}")
```

If the check fails, his colleague should export the counts slot from Seurat rather than the data slot, for example:

```r
GetAssayData(seurat_obj, assay = "ADT", slot = "counts")
```